**What is the zoom-meeting-sdk-web-client-view skill, and can I call it myself?**

The zoom-meeting-sdk-web-client-view skill belongs to the partner-built Zoom plugin in the GitHub repository anthropics/knowledge-work-plugins. It covers Client View, the full-page form of the Zoom Meeting SDK for Web that is driven through the `ZoomMtg` object. Its front matter marks it `user-invocable: false`, so it is not set up for users to call directly. It lists five triggers:

```yaml
user-invocable: false
triggers:
  - "meeting sdk client view"
  - "zoommtg"
  - "full page zoom ui"
  - "password"
  - "preparewebsdk"
```

Three of those triggers echo Client View's API: the `ZoomMtg` object, the meeting password parameter and the `prepareWebSDK()` call.